An internal communications manager at a publishing house needs a calendar showing what staff should read about the new Claude, and when. The Claude Enterprise end-user rollout kit, which explains unified Claude (chat and Cowork as one experience), has four pieces for all employees, each with its own timing:

- The announcement template goes out a few days before each group gets access.
- The "What's changing for you" page is linked from the announcement.
- The quick-start is for the first week each group has access.
- The end-user FAQ is linked from the announcement and from the intranet.

For a team starting on Monday, he sends the announcement the week before with both links and shares the quick-start once access begins. The kit doesn't apply to organizations using zero data retention for Claude Code, the HIPAA-ready configuration, or customer-managed encryption keys, which can't get unified Claude yet.